Marlene supervises two warehouses for a stationery wholesaler that keeps its stock records in Bling. Twice this month a popular notebook ran out before anyone noticed, and she wants an easier way to see current quantities at both locations and spot what is running low.

The Inventory Management capability of Bling MCP addresses this. Bling MCP is a plugin in the Claude marketplace that connects a Bling account to Claude. It lets users check real-time stock balances across warehouses and identify items near stockout, meaning items close to running out.

After connecting the account, Marlene can ask Claude in plain language for the stock balance of the notebook across warehouses, or which items are near stockout. The plugin's stock-related tools include these two:

```
getStockBalance
createStock
```